**I assumed API and Git providers would be under Products in the new Claude Organization settings menu. They aren't. Where should I be looking?**

Try the Organization section instead. In the new menu on Team and Enterprise plans, that section gathers the pages that concern your whole organization. It includes Organization and access, Data and privacy, Capabilities, API, and Git providers, plus other organization-wide pages. Select "Organization" in the menu and its pages will show. You will only see the ones you had before the menu changed. When you know a setting's name but not its section, Search at the top of the page is another way to reach it.